After switching on automatic recaps and smarter recordings in his company's Zoom account, Tomasz, a sales engineer, assumes Claude now has permission to read them. He asks whether he can skip adding permissions to the Zoom app that he registered.

He cannot. According to the MCP OAuth setup guide in the partner-built Zoom plugin for Claude, enabling Smart Recording and Meeting Summary does not replace the MCP OAuth scopes, the granular permissions that each tool requires. The two things do different jobs. The AI Companion settings affect whether useful recap and transcript content exists for MCP retrieval, while the scopes are what the tools need in order to run. Tomasz therefore keeps both settings on and also adds scopes such as `meeting:read:search` for `search_meetings`, `meeting:read:assets` for `get_meeting_assets`, and `cloud_recording:read:content` for `get_recording_resource`.